A monthly spreadsheet is how the developer of a beekeeping-log app tracks what each vendor costs. Now that Claude summarizes hive inspections through her Azure setup, she adds a row and needs three cells filled: who bills, in what unit, and where she watches the spend.

Claude in Microsoft Foundry answers each one. Payment for Claude usage goes through the Azure Marketplace. The billing unit is the Claude Consumption Unit. Costs are managed through her own Azure subscription.

Her row therefore reads "Azure Marketplace," "Claude Consumption Units," and "Azure subscription." The entry holds for both deployment types in which Claude is available in Foundry resources, Global Standard and US Data Zone Standard, since each is billed in Claude Consumption Units through the Azure Marketplace.